Months ago, a developer of a podcast show-notes generator added a date check to the budget forecast: after August 31, 2026, raise the Claude Sonnet 5 rates. That branch can be deleted. On the Claude API, Claude Sonnet 5's price of $2 per million input tokens and $10 per million output tokens is now the standard price.

The $2/$10 price was announced at launch as introductory pricing through August 31, 2026, with an increase to $3/$15 per million input/output tokens scheduled for September 1, 2026. That increase will not occur. The forecast should use $2 for input and $10 for output on both sides of the date. A month with 10 million base input tokens and 2 million output tokens on Claude Sonnet 5 costs $20 plus $20, or $40.